A client who owns a bakery hears that her advisor now uses an AI assistant when reviewing accounts. She asks whether the software will be picking her investments or buying and selling on its own.

Her advisor uses the BlackRock Advisor Center connector for Claude, and its marketplace listing answers the question directly: "All analysis is advisor driven." The advisor brings the questions and the client context, and the connector provides what the listing calls objective portfolio insights and analytics. It does not provide investment advice, and it does not recommend or place trades.

In practice, the advisor asks something like "Show me the impact on risk and cost if I replace this fund," one of the listing's suggested prompts. The connector supplies the analysis, and it neither recommends the replacement nor carries it out.